**A colleague told me the BigID plugin for Claude is only a connector with a single security skill. Is that accurate?**

No, the BigID plugin lists six skills alongside the official BigID MCP connector:

- `bigid-access-graph`
- `bigid-create-assessment-template`
- `bigid-create-jira-tickets-for-policy-violations`
- `bigid-regulations-and-frameworks`
- `bigid-security-posture`
- `bigid-shadowai-and-ai-risk`

Two of them, `bigid-security-posture` and `bigid-shadowai-and-ai-risk`, triage security cases. The remaining four build an access graph, create an assessment template, turn risk cases into Jira tickets and generate a compliance evidence report, in the order listed above.